At a car dealership group, an overnight job drafts follow-up emails in bulk through the Message Batches API. The engineer wants that job's spending alone, but the totals also reflect colleagues experimenting in the Console and working in Claude Code.

Organization totals in the Usage and Cost Analytics API include both of those uses. The `products[]` filter narrows them, and it belongs on both endpoints. The values for API traffic are `messages_api`, `message_batches_api` and `managed_agents_api`.

```
GET /v1/organizations/analytics/usage?products[]=message_batches_api
GET /v1/organizations/analytics/cost?products[]=message_batches_api
```

The filter keeps only rows attributed to the named products. Rows that carry no product disappear, and so does traffic attributed to a different product. The engineer therefore runs the same reads without `products[]` and compares the two totals to see how much the filter dropped.